**We're an IT team facing a multi-year migration. What does Tessera AI say its agents actually do, step by step?**

According to Tessera AI's listing on the Claude Marketplace, the work runs in two broad stages. First, its AI agents map the code, configuration and data across a company's whole estate of systems. Then they plan and execute the migration work, which the listing describes as work that usually takes large teams years. Tessera claims that this approach compresses modernization timelines for IT leaders and carries less risk to core operations. Both the shorter timelines and the lower risk are Tessera's claims about its own product, which is powered by Claude.